**Sandbox type and `networking.type`: the first two recommendations**

The sandbox is where an agent's tools run, and Claude Managed Agents (beta) offers a cloud or a self-hosted one. Anthropic recommends cloud, with one exception: choose self-hosted when tools must run on infrastructure you control. The environment's `networking.type` is the next decision. Set it to `limited` and list only the hosts the agent needs. That network setting applies to cloud environments, so a self-hosted sandbox needs equivalent limits in your own firewall.